The numbers didn't match in a survey analysis tool. Its developer had estimated input tokens from the prompt text she wrote, switched from asking politely for JSON to sending a schema with each request, and saw the input count rise a little although her prompt was unchanged.

This is expected with structured outputs on the Claude API. When a request sets a response format through `output_config.format`, Claude automatically receives an additional system prompt explaining that format. The developer doesn't write or send it. It raises the input token count slightly, and it costs tokens like any other system prompt.

For a tool that processes many short survey answers, the cost estimate should come from requests that include the schema, not from the bare prompt. If results aren't needed immediately, batch processing works with structured outputs and carries a 50 percent discount.